A repeat apply of the setup is how you return a Google Cloud Storage bucket to its original default key in Enterprise Frontier Safeguards (beta). Run it from the same folder with the same values you used before, and confirm that the plan destroys nothing. Then send the Admin API attach request for the customer-owned storage bucket again. Keep the other key enabled afterward, because any objects written while it was the default remain encrypted with it.